"Identify requirements" is Phase 1 of the agent implementation workflow in Anthropic's "Zero Trust for AI Agents" guide. In this phase an organization defines three things: the regulatory requirements it needs to meet, the operational goals it is trying to accomplish, and the constraints it is working within. The phase also calls for getting security, legal, compliance and business stakeholders aligned before anything is built.